**I've got a Google Cloud project ID, a region and a credentials value. What in the Anthropic Go SDK accepts those for Claude Models on Google Cloud (Google managed)?**

The `vertex` package does. For Claude Models on Google Cloud (Google managed), import it from the SDK's module:

```go
import "github.com/anthropics/anthropic-sdk-go/v2/vertex"
```

It offers two functions, and both take a context, the region and the project ID:

- `vertex.WithGoogleAuth(ctx, region, projectID)`
- `vertex.WithCredentials(ctx, region, projectID, creds)`

Since you already hold a credentials value, `vertex.WithCredentials` is the one with a `creds` argument for it. Check which offering you're on first: Claude Models on Google Cloud (Anthropic managed) is a separate one, served by the SDK's `googlecloud` package, whose client is in beta.